**On my laptop, a second `ant apply` got stopped while the first was still going. So I can count on that protection in GitHub Actions too, right?**

That guard is narrow. The `ant` CLI's `ant apply` stops a second run only when the same user starts both on the same machine with the same lockfile (`claude-lock.json`). Outside those conditions it won't stop an overlap, and only one apply should run at a time, so the workflow has to serialize the runs:

```yaml
jobs:
  apply:
    concurrency: ant-apply # one apply at a time
    steps:
      - uses: actions/checkout@v5
        with:
          ref: main
```

The `concurrency` setting keeps applies from running together. Checking out `ref: main` fetches the tip of the branch, so a queued run has the lockfile commit that the previous run pushed.